A chemistry postdoc named Lena helps administer her lab's Claude workspace. The first invoice after applying the academic discount arrives with a total of zero dollars, and she worries that billing has broken or that the group's access is about to lapse.

That total is expected. On the Claude Team plan for scientists, Standard seats cost $0 per user per month, so a workspace in which every seat is a Standard seat receives monthly invoices of $0. Her lab has no Premium seats, which are the ones priced at $15 per user per month, so there is nothing to charge. The discounted pricing lasts 12 months from sign-up, after which seats renew at the then-current price for this plan, and workspace admins are notified before that happens.